Replacing the connect token resolves two errors in the tunnel client's log of an MCP tunnel in Claude Enterprise. For `HTTP 401 Unauthorized`, first look at the token's status on the tunnel's page in claude.ai, then replace it. For `invalid credential`, replacement helps when the stored connect token belongs to another tunnel. That old token is listed on the other tunnel's page, and you should revoke it only if no install of that tunnel uses it.